A hobbyist who tracks bird sightings has decided to put her small project on Val Town. She already works with Claude and wants to know whether something exists that connects it to that platform, and whether it comes from the platform's own makers or from an outside developer.

The Claude marketplace lists a plugin for this purpose, called Vals. Its listing names Val Town as the maker, so it comes from the same company whose platform she is using. The stated purpose is short: "Build and deploy on Val Town." That wording covers both parts of her goal, creating the project and getting it deployed. She can find the entry among the marketplace's plugins at https://claude.com/marketplace/plugins/vals.